**Who can use Claude Mythos 5.2**

Claude Mythos 5.2 is restricted to organizations verified through Anthropic's verification programs, of which the Cyber Verification Program is one example. It is the counterpart to Claude Fable 5.2 and has the same capabilities. An organization planning to adopt it should confirm its access to Claude Mythos 5.2 specifically, and only afterward change the model ID in its requests to `claude-mythos-5-2`.